**One turn stalls when compaction triggers**

*Question:* Long chat on the Claude API, compaction set at a token threshold. One turn deep in the session is noticeably slower. Cause, and can I avoid it?

**Answer:** Threshold compaction would explain it. Compaction swaps older turns for a summary that the model writes on the server. With a token threshold, the request that crosses it writes the summary first, so that turn waits for the extra generation. Where an on-demand form of compaction is available, you can avoid the stall: send a separate request in the background while the context still has room. That request returns the summary, and no turn waits for it. Confirm that the on-demand form is offered before designing around it, and test recall on an eval.